**In the Zoom plugin's Unity join example, the session-join handler gets hooked up after `JoinSession` returns, right?**

No, it is attached earlier. In the Unity Session Join Pattern from the video-sdk skill of the Zoom plugin for Claude (partner-built/zoom-plugin in anthropics/knowledge-work-plugins), the subscription sits between initialization and the join call. `OnSessionJoin` is the event on the `zoomSdk` object, and `HandleSessionJoin` is the handler method added to it:

```csharp
zoomSdk.Initialize(initParams);
zoomSdk.OnSessionJoin += HandleSessionJoin;

zoomSdk.JoinSession(sessionName, userName, token);
```

So `zoomSdk.Initialize(initParams)` has already run when the handler is added, and `HandleSessionJoin` is already subscribed by the time `zoomSdk.JoinSession(sessionName, userName, token)` is called.